**Does every incident brief from the legal plugin tell you to bring in an outside law firm?**

No. The `/brief` skill in Anthropic's legal plugin attaches a condition. Its note for incident briefs reads: "Recommend outside counsel engagement if the matter is significant". Claude is told to recommend engaging outside counsel when the matter is significant, not on every run of `/brief incident [topic]`.

This recommendation is separate from the skill's general caution, which applies to all briefs: the command assists with legal workflows but does not provide legal advice, and qualified legal professionals should review briefings before they are relied upon.